During a cleanup, Hannah wants only to rename the entry that lets her agency's GitHub Actions workflows obtain Claude API tokens. The entry's stored conditions never pinned access to her agency, and the rename alone does not go through.

The entry is a federation rule, and its conditions are the `match` object. On well-known shared issuers (GitHub Actions, GitLab, Buildkite, Terraform Cloud, Google), the Claude API's beta Update Federation Rule endpoint re-checks on every update that the rule constrains tenant identity. If the stored `match` does not, any update, even a rename or a description change, must supply a conforming `match` in the same request. An identity-bearing claim, a tenant-pinning subject prefix or a CEL condition on such a claim conforms. Using an `org:admin` OAuth token, Hannah sends both changes together:

```json
{"name": "prod-deploy-pipeline", "match": {"subject_prefix": "repo:YOUR_ORG/"}}
```

This `match` replaces the old object entirely.